Who on Anthropic's side calls the roles in your Enterprise Frontier Safeguards (EFS) S3 bucket setup for Claude? The callers are IAM roles in a single Anthropic AWS account, and their names follow the job. Calls to the transcripts role come from roles matching `anthropic-storage-broker-*`, while calls to the review role come from roles matching `anthropic-review-broker-*`. The Terraform file sets that account's ID to `804820989669`. Since the account is present only in standard AWS regions, the setup can't be used in AWS GovCloud (US), China or other separate parts of AWS.